A group spend limit in Claude Enterprise works as a per-member default. It is not a pooled budget that the group draws down together. The Spend Limits API treats it as one level that members can inherit a limit from, in organizations that use group-based limits, and each member who inherits it is gated against that member's own spend.